**Three ways the Claude Office add-in can reach Microsoft Foundry**

Some users of Claude for Microsoft 365 type nothing to reach Microsoft Foundry: their admin has already filled in the Azure resource name and API key, so the connection happens automatically. Others are signed in with their Microsoft work account and no key at all, because the admin turned on keyless sign-in. Everyone else gets the values from IT, enters them, and selects Connect. All three are sign-in cases of the Foundry direct connection path.